**Prompt caching on the invoice: questions from a finance reviewer**

Prompt caching on the Claude API stores a prompt prefix so that later requests can reuse it. Storing the prefix is a cache write, and reusing it is a cache read. Each is priced as a multiple of the model's base input token price.

*Why do some input tokens cost more than the base rate?*

Those tokens are cache writes. An entry with a 5-minute TTL (time to live) is written at 1.25 times the base input price, and an entry with a 1-hour TTL at 2 times. On Claude Sonnet 5, with a base of $2 per million tokens, the two rates are $2.50 and $4.

*Can we budget every read at one tenth of base?*

No, because the read price depends on the model. The standard multiplier is 0.1x. Claude Opus 5.6, Opus 5.5, Sonnet 5.6 and Sonnet 5.5 read at 0.05x, and Claude Fable 5.2, Mythos 5.2, Fable 5.1 and Mythos 5.1 read at 0.025x.

*Does the Batch API discount replace these rates?*

It stacks with them, as do long context pricing and data residency pricing.

*Do cached tokens count when a model is priced by prompt length?*

Both cache reads and cache writes count toward the request's prompt length. Claude Haiku 5.5 has one rate for prompts up to 100,000 tokens and another above that, so 95,000 tokens read from cache plus 10,000 new tokens make a prompt over 100,000 tokens.

*Engineering moved from explicit breakpoints (markers on individual blocks) to automatic caching (one top-level `cache_control` field). Did the rates change?*

They did not. Both methods share the same infrastructure, so pricing, minimum token thresholds, context ordering requirements and the 20-block lookback window apply identically.